`thinking.block_binding` is a field in Claude API requests that a model gateway should pass along when it handles model calls from a self-hosted Claude Managed Agents server. It goes together with the `anthropic-beta` header, which the gateway should forward whole. The two let models keep their earlier thinking. A model gateway here is a service that you run and that the server sends its model calls to. Configure the forwarding on the gateway first, and restart your servers only after that.